Someone signing in with Claude could end up inside a stranger's account if your code treats two different addresses as one, for example by dropping dots or the part after a `+`. The Sign in with Claude beta therefore has you compare the ID token's `email` claim with each address that your lookup returns, in full, after lowercasing A to Z and no other letters. Unless an authentication library obeys this and every other rule of the account-linking step, don't allow its email-based account linking.